Rosa sells hand-dyed yarn from a small studio and advertises on Pinterest, because that is where knitters look for ideas. She already uses Claude and wonders whether she can handle her advertising there too, from setting up an ad to checking how it did.

The Claude marketplace lists a plugin for this, called Pinterest Ads by Markifact. Its listing describes the purpose in one line: "Create, manage and report on Pinterest Ads in Claude." Those three verbs match Rosa's needs. She can create new ads, manage the ones already running, and get reports on them, all in Claude.

According to the listing, Markifact's Pinterest Ads MCP does this work, and every change waits for the user's approval. Rosa would therefore approve each change to her advertising before it is made.